`stop_details` in Claude Managed Agents is `null` on every turn that wasn't refused. For an ordinary turn, then, there is no object to read a `type` from, and code has to guard against the null before reaching inside. The Python lines below do so, with `stop_details` holding the parsed JSON value. Check `stop_reason.type` as well, since it can be the only sign of a refusal.

```python
details_type = None
if stop_details is not None:
    details_type = stop_details.get("type")
```